Which route should your web framework register for Anthropic's verdict requests? Whichever you like, for instance the path in `https://hooks.example.com/verdicts`, as long as the administrator enters that full address. Nothing gets appended. Watch for rules that forward callers elsewhere: the AI security server must answer directly, with no redirect, so enter the final address. The whole URL is the Inference hooks endpoint, a setting that exists only for Claude Enterprise organizations.